**Import trouble: `FileUploadParams` resolves, but `BetaManagedAgentsFileResourceParams` isn't in the same package. Where is it in `anthropic-java`?**

The file classes for Claude Managed Agents are split across two beta packages in the Anthropic Java SDK:

```java
import com.anthropic.models.beta.files.FileUploadParams;
import com.anthropic.models.beta.files.FileListParams;
import com.anthropic.models.beta.sessions.BetaManagedAgentsFileResourceParams;
```

`com.anthropic.models.beta.files` holds `FileUploadParams`, which you pass to `client.beta().files().upload(...)`, and `FileListParams`, which you pass to `client.beta().files().list(...)`. The class you're missing, `BetaManagedAgentsFileResourceParams`, is in `com.anthropic.models.beta.sessions`. It describes an uploaded file as a resource attached to a session, using `.fileId(file.id())`. Code that uploads a file and then mounts it in a session therefore imports from both packages.